# Signals from the preserved-thinking check

Preserved thinking on the Claude API ties each `thinking` block to the conversation that preceded it. A replayed block whose earlier conversation was edited fails the prefix check. What a developer sees then depends on what the request sent.

**The contract is in the body.** With the beta `thinking-binding-controls-2026-08-01`, the response includes `input_transformations`. A diagnosis header may arrive as well, but it is best-effort and unpublished. Blocks can be dropped when no diagnosis header comes back, so monitoring belongs on the body field.

**The beta header alone observes.** Suppose a request sends the beta name but leaves `prefix_mismatch_behavior` unset, and gets no error. Failures are recorded as `thinking_mismatch_allowed` and no block is dropped. This mode suits a search for edits in production traffic. It cannot show what enforcement costs, since nothing was enforced.

**The setting enforces.** Its documented name is `block_binding.prefix_mismatch_behavior`, placed under `thinking`, and it takes `"error"` or `"drop_block"`. Production code should spell it exactly so. This fragment omits the rest of the request:

```json
{
  "thinking": {
    "block_binding": {"prefix_mismatch_behavior": "drop_block"}
  }
}
```

**`"drop_block"` has three proper uses.** It serves for measuring, as a recorded stopgap while an edit is being fixed, and for a planned drop such as the one after a summary your own code wrote. Leaving it on to mask a change that the code keeps making is a misuse. Before relying on it, run evals on your own workload. While it is on, count the responses in each session whose `input_transformations` holds a `prefix_binding_mismatch` entry.